Server tools require no additional user interaction on the Claude API. Claude runs such a tool internally and incorporates the results directly into its response. Errors come back from the API side too. When a server tool hits one, such as a network issue during web search, the API places the error inside that tool's result block.